A Claude Tag reply mode is traced to the Slack channel whenever that channel stores one. If no mode is stored and `include_inherited=true` is in effect, meaning the settings that apply are shown and not only those stored, the reported level is `default`. The Anthropic Terraform provider gives this answer in `sources.reply_mode`, a read-only attribute of the `anthropic_beta_claude_tag_slack_workspace` resource.